**Q: My guess is that when a question looks suspicious, the claude-for-legal triage skill runs the PM through a full intake checklist and then rules on it. True?**

No, on both counts. The trap check in the `is-this-a-problem` skill, part of the product-legal plugin in Anthropic's anthropics/claude-for-legal repository, handles questions that seem fine on the surface but have a twist. If such a trap might be present, Claude is told to ask a single catch question before answering: "One question, not a checklist." Nor does the skill call for a ruling from the wording alone. When the reply to the catch question suggests a real issue, Claude is to flag it for research and route it, rather than pattern-match to a legal conclusion from the question itself.